**Guardrail metrics and perf fields as second targets**

Guardrail metrics and perf fields become candidate targets in `/claude-api hillclimb` once the original goal for the Claude-powered app has plateaued. The candidate to propose is the untried one with the most headroom. The analyzer is pointed at it for another round, under the constraint of not regressing what has already been won. Asking the user comes first, because the user set the goal and may consider the work done. The loop stops only when no metric has obvious room, or it reports best-so-far and asks.